# Post-incident review: a CMEK key that failed verification

**Summary.** A platform team on Claude Platform created a key for customer-managed encryption keys (CMEK), the feature in which a key in the customer's own key management service (KMS) protects data that Anthropic stores. Clicking **Verify** failed, and the rollout slipped by an afternoon.

**Background.** A CMEK key lives in AWS KMS, Google Cloud KMS, or Azure Key Vault. The team chose AWS KMS and had already noted that the provider might charge for the key.

**Cause.** The key did not carry the team's Anthropic organization ID. That ID ties a key to an organization, and Anthropic's check rejects a key without it. The check runs on **Verify**; Claude Enterprise labels the same step **Add**.

**Fix.** The ID belongs in a key policy condition, a label, or a tag, depending on the KMS. The engineer added it where the setup page for AWS KMS shows, and verification passed.

**Second finding.** While editing the key policy, the engineer noticed a draft line that named a workspace by its `wrkspc_` ID. An AWS KMS key policy names workspaces by compartment ID, the UUID that Anthropic gives each workspace for encryption. The two values are different, so the draft line was corrected.

**Notes for the next rollout**

- If this key is ever shared with a second organization on Claude Platform or Claude Enterprise, it has to carry each organization's ID.
- The policy should not be copied unchanged to Claude Platform on AWS. There, the key policy names the AWS account instead of the organization ID.